**Timeline: an OKR across one quarter**

This timeline follows the guidance on OKRs (Objectives and Key Results) in the metrics-review skill, part of Anthropic's product-management plugin in the anthropics/knowledge-work-plugins repository. An Objective is a qualitative goal, and its Key Results are the quantitative measures of whether it was achieved.

**When the OKRs are set.** The skill wants goals that are ambitious but achievable. For stretch OKRs, the target is 70% completion. Its test for ambition is discomfort: confidence in hitting all of the OKRs means that they are not ambitious enough.

**At mid-period.** The team reviews its OKRs. If some Key Results are clearly off track, the skill recommends adjusting how effort is allocated.

**At the end of the period.** OKRs are graded honestly on the skill's scale:

- A grade of 0.0-0.3 means missed.
- A grade of 0.4-0.6 means progress.
- A grade of 0.7-1.0 means achieved.

**At the Quarterly Business Review.** Product, engineering, design and leadership meet for 60-90 minutes to assess product performance strategically and set goals for the coming quarter. OKR scoring for the quarter is on the agenda, along with trend analysis for all L1 metrics (the product's health indicators), year-over-year comparisons, competitive context such as market changes and competitor movements, and an account of what worked and what did not.

**Out of that meeting.** The group sets OKRs for the next quarter and adjusts product strategy based on what the data shows.